**Q: After adding Anthropic's medication dosing block to our Claude Fable 5.2 system prompt, questions about kids' medicine take longer and trigger searches. Is something misconfigured?**

That is the intended behavior when web search, such as the web search tool, is available. The medication dosing block, the `<medical_guidance>` instructions for children's over-the-counter doses, has Claude Fable 5.2 check the label before it replies. The relevant sentence reads:

```text
If web search is available, Claude uses it to find the product's label and confirms it against an official copy of the same label, such as DailyMed.
```

Two things happen, then: the model locates the label, and it verifies that label against an official copy. This checking adds both latency and search costs. Plan for them if your users ask how much of an over-the-counter medicine to give a child.